# Timeline of a file review through the Google Drive API v3

This sequence traces one file from review to handover, using endpoints described in the google-drive-api skill of Anthropic's claude-tag-plugins repository.

**Stage 1: invite reviewers.** Each permission has a `type` (`user`, `group`, `domain` or `anyone`) and a `role` (`owner`, `organizer`, `fileOrganizer`, `writer`, `commenter` or `reader`). A reviewer receives a `user` permission with the `commenter` role. Since it is a `user` or `group` permission and its role is not `owner`, it can carry an `expirationTime` in RFC 3339 format.

**Stage 2: collect feedback.** A reviewer sends `POST /files/{fileId}/comments` with `{"content": "..."}`. The optional `anchor` or `quotedFileContent` fields produce an anchored comment. Comment endpoints require an explicit `fields=` param.

**Stage 3: answer and close.** The author posts to `/files/{fileId}/comments/{commentId}/replies`. A body of `{"content": "..."}` is an ordinary reply, and `{"action": "resolve"}` resolves the comment. If the matter returns, `{"action": "reopen"}` reopens it.

**Stage 4: fix the approved version.** A `PATCH` to `/files/{fileId}/revisions/{revisionId}` with `{"keepForever": true}` pins that revision. For Workspace files, `{"published": true}` publishes it. If the file is binary, a `GET` on the same path with `?alt=media` downloads that revision's content; this works for binary files only.

**Stage 5: clean up.** Unwanted revisions are removed with `DELETE /files/{fileId}/revisions/{revisionId}`, which applies to non-head revisions.

**Stage 6: hand over.** Moving the file to a new owner takes both `role=owner` and the param `transferOwnership=true`. An `owner` permission cannot be given an `expirationTime`.